Programmatic tool calling on the Claude API lets code running inside the `code_execution` tool call your client tools. The resulting `tool_use` block originates from that code rather than directly from Claude, and its `caller` field names the `code_execution` block responsible. The code has started and is paused. Sending `tool_result` blocks, together with the `id` from the response's `container` field, resumes it. The result block for `code_execution` arrives when the code completes, possibly after several rounds of tool results.